Marcus maintains a game studio's build scripts and wants to stop Claude Code from editing a folder of generated assets. His draft check has grown three branches: one for `~/game/generated/`, one for `./generated/`, and one for the full path, because he fears Claude could slip past by spelling the location differently.

One branch is enough. In a `PreToolUse` hook, the handler that Claude Code runs before processing a tool call, `tool_input.file_path` is always absolute for the file tools `Write`, `Edit`, and `Read`. Claude Code expands `~` and relative paths before hooks run, so a path-matching hook can't be bypassed through a `~` or relative spelling of the same path.

Marcus can match the segment `/generated/` in the absolute path. If teammates use Windows, the path arrives with backslashes there, and the hook must normalize separators before comparing.